Anthropic's process-doc skill, part of the Operations plugin in anthropics/knowledge-work-plugins, lists four situations in which it should be used. The first is formalizing a process that lives in someone's head. The second is building a RACI matrix (Responsible, Accountable, Consulted, Informed) to clarify who owns what. The third is writing a standard operating procedure (SOP) for a handoff or audit. The fourth is capturing the exceptions and edge cases of how work actually gets done.